**Questions about doubtful brand material in the Brand Voice plugin**

These answers cover how the discover-brand skill in Tribe AI's Brand Voice plugin for Claude Cowork treats material that may be useful but needs care.

*What happens to a detailed document from an author with little authority?*
Triage flags sources with high specificity but low authority for review. Specificity, the fourth ranking factor at 15%, ranks actionable guidance above vague principles. Its scale runs from 0.2 for abstract values only ("We believe in innovation") through 0.4 for general principles ("Be authentic") and 0.7 for detailed guidelines ("Tone should be warm but professional") to 1.0 for specific rules with examples ("Use 'platform' not 'tool'").

*How is disagreement handled?*
Sources with conflicting information are flagged for review, and the score reflects the conflict too. Cross-Source Consistency, the fifth factor at 10%, gives 0.1 to an element that another source contradicts. An element seen in 1 source only gets 0.4, one seen in 2 independent sources gets 0.7, and one seen in 3 or more gets 1.0.

*Are outdated documents ignored?*
STALE is the category for content superseded by newer versions. STALE sources that teams may still be referencing are the third kind flagged for review.

*Does trust change when a company has no official brand guide?*
Yes. When no AUTHORITATIVE sources (official, approved documentation) exist, the trust weights of the other four categories rise, and the skill's ranking reference gives a reason for each. For STALE, even old docs matter more when nothing current exists. For CONTEXTUAL, design and competitive context is more valuable without formal docs. For OPERATIONAL, templates become the primary explicit evidence. For CONVERSATIONAL, transcripts are the best signal for how the brand actually communicates.